**Recording exceptions that apply to a single IP matter**

Some client matters call for handling that departs from a practice's usual posture. The ip-legal plugin in Anthropic's claude-for-legal repository offers examples: measured enforcement despite an aggressive house default because the counterparty is a key channel partner; extra marketing sign-off before any letter goes out; or clean-team files that stay unreadable even with cross-matter context (reading across matter folders) switched on. Such deviations hold for one matter only. The matter-workspace skill's `matter.md` template collects them under the heading "Matter-specific overrides".